Your worktree is declared off limits to a copied Claude Code session that has been moved out of it: the copy is instructed not to enter it, change files in it, or execute commands there. Changing the worktree isolation setting doesn't remove this instruction. It applies to background copies of a conversation made with `/fork`, the command whose copies show up in agent view (research preview).